**Retries and dropped batches in Claude Code's `telemetry` mod**

The `telemetry` mod built into Claude Code retries a batch of analytics rows once when the event-logging ingest refuses it with a server error, a timeout or a rate limit. If the ingest refuses again, the batch is dropped. A batch is also dropped when the session has no first-party credential to send it with. Whatever happens to a batch, the mod writes that outcome as one line in the debug log.